**Q: My Linear × Claude Managed Agents bridge is on a public URL. What stops a stranger from installing it in their own Linear workspace and running sessions on my Anthropic credentials?**

The risk is real, since `/oauth/authorize` has no login and anyone who can reach the server could install the agent in a Linear workspace they administer. The gate therefore fails closed. With `LINEAR_ALLOWED_ORG_IDS` unset, the bridge serves only the first workspace to install. A later install from a different workspace gets a 403, its token is revoked, and its webhook events are ignored.

Because the first install owns the bridge, the setup guide says to install your own workspace right after starting the server and to check that the log line names it.